Diego meant to open only the documentation area of a partner's site to Claude Tag sessions, so he entered the pattern `/docs`. Reviewing it later, he realises that a path such as `/admin/docs-export` also fits.

The cause is how `match.path_patterns` works on a Bundle Domain, the network rule of a Bundle. The field holds RE2 regular expressions for paths, and a pattern can match anywhere in the path, not just at the start. Anchoring it solves his problem: `^/docs(/|$)` requires the path to begin with `/docs`, followed by a slash or the end of the path.

He sends the corrected pattern through Update Bundle Domain, a beta Claude Tag endpoint of the Claude API:

```json
{"match": {"path_patterns": ["^/docs(/|$)"]}}
```

The array is sent as the whole list of patterns. Setting `path_patterns` to null instead would make the rule cover every path.